Financial statements, invoices, tax compliance status, tax retentions, tax returns and tax status each have a tool named after them in one connector from the Claude marketplace. The first two subjects appear in `fiscal_list_financial_statements` and `fiscal_list_invoices`. The four tax subjects appear in `fiscal_list_tax_compliance_status`, `fiscal_list_tax_retentions`, `fiscal_list_tax_returns` and `fiscal_list_tax_status`. Together these six are the fiscal tools of Belvo MCP, the connector that gives Claude a user's own financial information to work from.